A method appearing on a Java builder is not proof that a batched Claude request is allowed to use it. When moving a Messages API request into asynchronous processing with the Anthropic Java SDK, check that it leaves `stream`, `speed` and `fallbacks` unset and that `max_tokens` is not 0. The Message Batches API excludes those four settings from batch requests, whatever the builder offers.